To have Claude edit a Google file in place, a user can open the doc, sheet, or deck and select the part of interest. Claude is able to see that selection, read the open file, and apply its changes to the file itself. These abilities belong to the Claude for Google Workspace add-on, announced by Anthropic in public beta on October 6, 2026.